A 200 MB request gets different outcomes depending on where it goes on the first-party Claude API. The Files API (500 MB limit) and the Message Batches API (256 MB limit) both have room for it. The Messages and Token Counting endpoints stop at 128 MB, and the beta Sessions, Agents, and Environments endpoints stop at 32 MB, so each of those rejects it with HTTP status 413 and the error `request_too_large`.